**Q: Which portfolio numbers go into a `/pre-meeting` pull, and does anything warn me if the balances are out of date?**

The pre-meeting skill of Claude for Financial Advisors reads the portfolio platform (for example Orion Connect, Addepar or Envestnet/Tamarac) at both household and per-account level. It pulls holdings, market values, performance vs. benchmark, allocation vs. target and drift, realized and unrealized gains, income and fees, cash balances and large flows for the review period.

The warning depends on the connector. Where it exposes reconciliation status, as Envestnet/Tamarac does by returning `reconciliationStatus` and `lastReconciliationDate`, Claude is told to pull and surface it, and to flag stale or unreconciled data before quoting balances built on that data.